**Our ingestion service needs to read flagged messages unattended. What replaces the CLI login?**

We run a job on Claude Platform that polls for Safety Cases, and no person is around to sign in.

**Answer:** Use Workload Identity Federation, which is the way a workload gets an access token for message reads in the Safety Cases API (beta, part of the Compliance API). Set it up like this:

1. Create a federation rule in the Claude Console with the `flagged_messages:read` scope.
2. Match that rule to exactly one workload identity.
3. Make sure the service account on the rule has the admin role, which it needs too.

The SDK and the CLI pick the token up from your federation settings. Keep in mind that the token reaches every workspace in the organization.